At a university research lab, four people have each written standing guidance for @Claude, the agent tagged in the lab's chat: one for the whole organization, one for the workspace, one for a channel and one on an identity profile. The lab manager wants to know how the pieces are arranged in a session.

This guidance is called custom instructions, free text appended to Claude's system prompt. The config-guide skill of the claude-tag-troubleshoot plugin, in Anthropic's claude-tag-plugins repository, says the pieces are concatenated at runtime in this order:

```
org-level agent  →  workspace agent scope  →  channel agent scope  →  each bound profile's addendum
```

The organization's text comes first, followed by the workspace's and then the channel's. The instructions addendum of each bound identity profile comes last. Because the pieces are joined, the channel's text is added after the organization's text rather than replacing it.